Reaching an outside service and following tailored guidance are separate needs, and a Claude Managed Agents agent has a separate optional field for each. Best-practices context, customized and delivered with progressive disclosure, is limited to 500 items and goes in `skills`. Standardized third-party capabilities, GitHub and Asana being examples, come from MCP server connections, of which an agent can have 20, each uniquely named. Those are declared to `agents.create()` in `mcp_servers`.